Where does a running tool loop expose settings such as the output token limit? The answer depends on the language, because the Claude API's tool runner (beta), which manages the cycle of requests and tool executions, has no single accessor shared by all SDKs. Ruby developers edit the values in place through `runner.params.update(...)`. PHP developers read them by calling `$runner->getParams()`. In Java the current values come from the method `runner.params()`, while Go needs no method at all, since `runner.Params` is a public field.